A crime novelist's drafting app is written in Rust. When Claude declines a scene, the developer wants another model to pick up the request, and she has started writing her own retry loop for it.

Server-side refusal fallbacks, a beta feature of the Claude API, handle this on the server. The Rust SDK, which is in beta, has no refusal fallback middleware, and server-side `fallbacks` is the replacement. She imports `MessageCreateParams` from the beta module, adds the beta name `server-side-fallback-2026-07-01`, sets `BetaFallbacksParam::Default`, and sends the request through `client.beta().messages()`. On a platform without server-side fallbacks, she would retry on the fallback model herself.

```rust
use anthropic::types::beta::messages::{BetaFallbacksParam, BetaMessageParam, MessageCreateParams};

let client = anthropic::Client::from_env()?;
let params = MessageCreateParams::new(
    "claude-opus-5-6",
    [BetaMessageParam::user("Write the scene where the detective finds the letter.")],
    16000,
)
.add_beta("server-side-fallback-2026-07-01")
.fallbacks(BetaFallbacksParam::Default);
let message = client.beta().messages().create(params).await?;
```